**Q: Our system has a Zapier integration but no API we can reach. Could we use Zapier to pull in all our past production records?**

Zapier fits your situation, but not that job. Tier 5 of the Claude for Manufacturing plugin's access ladder is a Zapier or iPaaS (integration platform) bridge, including Make or Workato, for systems with no reachable API but an existing integration. It is fast to stand up and right for event-driven pushes such as "a work order was created" or "a quality hold was raised." For bulk history it is the wrong tool; that belongs at Tier 7, a scheduled export. Otherwise the customer pays per record, forever, for something a nightly export would do for free.